**How credentials get onto a Slack session's requests**

When `@Claude` calls a connected service from a Slack channel, the credentials are attached to the request at the network layer, beyond the boundary of the session's sandbox. A developer used to keeping API keys and other secrets in a local environment for Claude Code needs a different route here. In Claude Tag that route is the channel connection, which an admin provisions.